Hannah manages a family-owned print shop, and this month was quiet: sales and enquiries barely shifted. She worries that a report with a heading promising three actions will invent problems just to fill the space.

The growth-pulse skill in Anthropic's Small Business plugin guards against this. Its output template tells Claude, "Do not manufacture drama," and says a calm month should read calm. Its example of a steady month opens with "Nothing moved much" and lists a single action, "Nothing urgent this week," while noting one thing worth watching: referral share that has grown three months running with no effort behind it.

The template gives its reason directly: "A pulse that invents three urgent actions every week trains the owner to stop reading it." A pulse is the skill's one-page growth report.